**Quick one: can I see how many of our people actually use Claude Design compared with the seats we've assigned?**

Yes. In usage analytics for Claude Team and Enterprise plans, open the Overview page and look at the "Who's using Claude?" section. It shows active members and assigned seats, groups, and members. The Active members and assigned seats chart has a dropdown that filters by product, and Claude Design is one of the choices. The same page also has a Summary with three headline figures: weekly active members, PRs created in Code, and sessions in Cowork.